At a regional hospital network's administrative office, two analysts have taken to Claude Cowork faster than anyone else and keep building useful workflows on their own. Their department head isn't sure whether to rein them in or let them run, and how the rest of the office would benefit either way.

Anthropic's guide "Deploying Claude across your organization" calls people like these champions and gives two-part advice: "Give champions room to build, and then provision their work so everyone after them has a leg up."

In practice the department head first leaves the two analysts space to keep building. Then, once they have something that works, she provisions it, meaning she makes their work available to colleagues. The reason the guide gives is the head start: people who adopt Claude Cowork later begin from what the champions already made rather than from nothing.